The office manager of a small architecture practice wants numbers before suggesting that the partners hand routine payments and billing to software. Qonto reported three for its Claude-powered agents in Anthropic's case study. Bank transfers were sent 2X faster: the user uploads an invoice and the operator agent, which handles admin tasks, does the rest, with no beneficiary search, amount entry or reference copying. Client invoices took 3X less time to create, because the agents draft them. Payroll ran 5X quicker, with a 15-to-20-slip run becoming one drag-and-drop bulk transfer. These are Qonto's reported figures, and in each flow the customer approves before money moves or confirms before an invoice is sent.